**A shared team document that Claude keeps current**

When a team on a Claude Team or Enterprise plan needs a document that colleagues can read, leave comments on, and edit in place, with Claude keeping the content up to date, the user creates an artifact from the Docs template. An artifact template is the starting point picked at creation, and the organization's admin decides whether Docs is among those on offer.